The config file for a hotel housekeeping app holds one constant named `BETA`. Two scripts share it: one creates the private link to the room-status server, and the other asks Claude which rooms are ready.

That constant needs to become two, because MCP tunnels on Claude Platform (research preview) involve separate betas for separate APIs. The Tunnels API uses `mcp-tunnels-2026-06-22`. A Messages API request that calls a tunneled Model Context Protocol (MCP) server follows the MCP connector format, so its `anthropic-beta` header carries an MCP connector beta: `mcp-client-2025-11-20`, `mcp-client-2026-09-15` or `mcp-client-2026-11-21`.

In the Python SDK, the room-status script passes the value as an argument to `client.beta.messages.create()`:

```python
betas=["mcp-client-2025-11-20"],
```

The provisioning script, which talks to the Tunnels API, keeps `mcp-tunnels-2026-06-22`.